An `@claude` mention is how you test a Claude Code GitHub Actions setup that uses a cloud provider, meaning Amazon Bedrock, Google Cloud's Agent Platform, or Microsoft Foundry. Write `@claude` in a comment on an issue or a pull request, then open the repository's Actions tab and watch the run. This test is the last setup step, after the GitHub identity, the cloud-side trust configuration, the repository secrets, and the workflow file are in place.